### What `eager_input_streaming` leaves for the client to check

`eager_input_streaming` streams a Claude API tool's input as it is generated, and it also stops the server from validating that input. The Python SDK's tolerant parser can then return incomplete data in two ways, each with its own check. A truncated input becomes a partial object, detected by `stop_reason == "max_tokens"`. Malformed JSON can become a silently truncated object, caught by validating the parsed input before running the tool.

```python
response = stream.get_final_message()
if response.stop_reason == "max_tokens":
    raise RuntimeError("tool input may be partial")
for block in response.content:
    if block.type == "tool_use":
        validate_tool_input(block)  # application-defined check
```